Priya works on a train with patchy Wi-Fi, refactoring a mobile app in Claude Code. In one tunnel the connection cut out after a few words had appeared, yet the turn carried on. In the next tunnel the turn stopped with a message.

The two outcomes depend on where the drop fell. If Claude had not yet completed any part of its response, thinking included, Claude Code sends the request again using exponential backoff (progressively longer waits), and the turn goes on even though some text was already streaming.

If the drop comes once thinking is complete but before any text or tool call has begun, Claude Code makes at most two quick re-attempts. Should the connection keep failing there, the turn ends with `Connection lost before a response was produced`. Before v2.1.227 that message read `Connection closed while thinking, before producing a response`.